Reviewing a teammate's pull request, Hiro looks at a script that screens shell commands for a Claude Code subagent. His question is what happens on bad input: does the command get stopped, or waved through?

The script is `validate-readonly-query.sh`, the `PreToolUse` hook of the `db-reader` subagent. Claude Code runs it before each Bash call and supplies JSON on stdin, which the script stores in `$INPUT`. These lines handle the edge cases:

```bash
COMMAND=$(echo "$INPUT" | jq -er '.tool_input.command // ""') || { echo "Blocked: can't read hook input" >&2; exit 2; }
if [ -z "$COMMAND" ]; then
  exit 0
fi
```

The two cases end differently. If `jq` can't read the input, the script writes "Blocked: can't read hook input" to stderr and exits 2, which blocks the call. If the input is readable but the command is missing, it becomes an empty string, and the script exits 0 without blocking.